**Recognizing older Claude Code disk messages**

Freeing space, inodes, or quota on the volume with Claude Code's temp directory, or restarting with `CLAUDE_CODE_TMPDIR` set to a directory on a volume with room, also fixes errors whose text differs from the newer `Disk full:` style. These include `Command output was lost: the temp filesystem at <dir> is full` (or `... is out of inodes`), `Your disk quota is full on the filesystem with Claude Code's temp directory <dir> (EDQUOT)`, and `The filesystem with Claude Code's temp directory <dir>, or your disk quota on it, is full (ENOSPC)`. Such wording came from releases before v2.1.309.